**We serve Claude Desktop its configuration from a bootstrap URL, and I need custom headers on that request. How?**

Claude Desktop v1.32885.1 (2026-08-18) added two managed configuration keys for this. `bootstrapHeaders` is an `object` of bootstrap request headers, and `bootstrapHeadersHelper` is a `string` for a bootstrap headers helper script. Those names apply to MDM deployment by plist or registry. The JSON equivalent is:

```json
{
  "bootstrap": {
    "headers": "<object>",
    "headersHelper": "<string>"
  }
}
```

Write the headers as a JSON object such as `{"Name": "value"}`. Release v1.40609.0 (2026-08-27) deprecated `bootstrapHeaders` written as a `"Name=value,…"` string or a `["Name: value", …]` list, with a cut-off of October 7, 2026, 12:00 PM Pacific Time. After the cut-off, those forms are rejected as malformed and no headers are sent.